OffDeal is an AI-native investment bank that helps founder-led businesses sell their companies, and it uses Archie, an agent built on the Claude Agent SDK. Anthropic's case study of the firm reports that OffDeal closed eight deals in its first year, totaling $91M in transaction value, with a team of two bankers. The case study sets that result against a market where a single deal typically takes 9 to 12 months.